**The `___` separator in gateway tool names**

`___`, three underscores in a row, is the separator that Amazon Bedrock AgentCore Gateway puts between a target's name and a tool's name. The gateway supplies MCP tools to Claude Managed Agents, which is in beta on Amazon Bedrock, and a target is what you put behind it. The full form is `<target>___<tool>`:

```text
target:      tickets
tool:        search_tickets
tool name:   tickets___search_tickets
```

The single underscore inside `search_tickets` belongs to the tool's own name and stays as it is.